Switching the standalone Claude Science desktop app on or off for an organization leaves a record in the Claude Compliance API. The record states the setting before the switch in `previous_value` and after it in `current_value`, using a boolean or null for each. It can be read through `GET /v1/compliance/activities`, inside the `updates` array of a `ClaudeOrganizationSettingsUpdated` activity, where its type is `claude_science_enabled`.